# Worked example: five errors while testing a Zoom authorization

Suppose a developer is testing an app's Zoom OAuth authorization and looks up each failure in `oauth-errors.md`, the error reference in the Zoom plugin, a partner-built Claude plugin in the anthropics/knowledge-work-plugins repository.

The first attempt ends in error 4709, "Redirect URI mismatch." The reference gives three possible states for `redirect_uri`: missing, null or incorrect. The developer finds a typo and corrects the value so that it matches the app configuration.

On the second attempt, Zoom returns 4732, "Creating authorization code error." The entry says the lookup service may be down, and that ELK logs usually throw this Internal Server error:

```
/lookup/v1/indexes POST 5005
```

The developer can have the DNS lookup service provider verify the server status, or can contact Zoom for support.

A later try produces an authorization code, but the token request fails with 4705, "Grant type is not supported from token endpoint." The developer switches to `authorization_code`, one of the valid grant types for `https://zoom.us/oauth/token`. The other examples listed are `refresh_token`, `account_credentials`, `client_credentials` and `urn:ietf:params:oauth:grant-type:device_code`.

Fixing that took more than 5 minutes, which is how long an authorization code lasts, so the retry yields 4733, "Code is expired". The developer regenerates the code. The same step would have answered 4734, "Invalid authorization code."

By now the developer has authorized the app more than once and reuses a token saved from an earlier round. Zoom replies with 4741, "The token has been revoked." With multiple authorizations, each earlier token is invalidated and only the last one issued counts as valid, so the developer switches to the most recent token.